Every Monday, Hyun-woo logs in to six staging servers and copies his agency's Claude add-ons onto each one, so web developers have them when they work remotely from the desktop app.

For plugins that come from the organization's allowed marketplaces, Claude Desktop does this job itself. In an SSH remote session, where Claude Code runs on the remote host, Claude Desktop copies plugins from the allowed marketplaces to that host. It copies their `hooks` directories too, but only within the limits on plugin hooks, so Hyun-woo shouldn't assume that every hook behaves on the host without restriction. If the agency's add-ons are plugins in a marketplace that its policy allows, he can drop the Monday routine for these sessions. He should review the hook limits for any plugin that depends on its hooks.